**Once I add Read and Send iMessages to Claude, it has access to my chats and contacts straight away, correct?**

No, adding it is not enough. The Read and Send iMessages extension, listed in the Claude marketplace, requires your explicit permission before it accesses either Messages or Contacts, and you give that permission through macOS security prompts. Until you have granted it, the extension has not met the condition for accessing those apps. As for the mechanism, the extension relies on macOS automation features to interact with Apple's Messages app, where it lets Claude send, read and manage messages.